`/v1/compliance/apps/projects/documents/{document_id}` addresses a project document in Anthropic's Compliance API. A GET there is "Get project document content", which returns detailed information for the document. The `/metadata` sub-path returns metadata without the content body. A DELETE on the document path deletes the document for compliance purposes.

```http
GET /v1/compliance/apps/projects/documents/{document_id}
GET /v1/compliance/apps/projects/documents/{document_id}/metadata
DELETE /v1/compliance/apps/projects/documents/{document_id}
```